**Q: My gateway returned an error with `Input tag 'advisor_20260301'` in it. What does Claude Code do with that?**

That message means the LLM gateway, or the upstream provider behind it, rejected the advisor tool entry in `tools` as an unrecognized tool type. Claude Code recognizes the rejection by a `400` or `422` response whose message names the tool type after `Input tag`, as in `Input tag 'advisor_20260301'`.

In v2.1.280 and later, Claude Code retries once without the advisor entry and without its `anthropic-beta` header value. Later requests to the same base URL omit both, and `/advisor` is unavailable, until Claude Code exits. Before v2.1.280, Claude Code didn't retry this rejection.